JPEG, PNG, GIF and WebP are the four image formats that Claude supports for uploads. A picture saved in any one of them can be attached for Claude to work with. These four make up the supported image list, which is separate from the list of document types such as PDF or DOCX that Claude also accepts.